Can an agent's searches be limited to every site under `co.uk`, or its fetches pointed at an IP address? In Claude Managed Agents neither works as a filter entry. Whole suffixes such as `com` or `co.uk` can be neither allowed nor blocked, and IP addresses fail however they are written. One-word names like `intranet` fail as well, along with `localhost` and anything ending in `.local`, `.localhost`, `.localdomain`, `.internal` or `.invalid`. The rule belongs to `allowed_domains` and `blocked_domains` on `web_search` and `web_fetch`.